**I'd like to wipe the description on one of our federation rules. If I leave the field out of the update, will that clear it?**

Leaving it out keeps the current text. The Claude API's beta Update Federation Rule endpoint (`POST /v1/organizations/federation_rules/{federation_rule_id}`) handles the `description` body parameter in three ways. A string of up to 2000 characters replaces the description, omitting the field leaves it unchanged, and `null` clears it. To wipe it, send:

```json
{"description": null}
```

A cleared description is stored as an empty string, so code that reads the rule afterwards should check for an empty string.